**Where does the schema go? I have a JSON Schema written and want my Agent SDK agent to follow it.**

Pass it to `query()` as an option, which is how you use structured outputs in the Claude Agent SDK. The option's name depends on the language: `outputFormat` in TypeScript and `output_format` in Python. In both, the value has a `type` of `"json_schema"` and a `schema` entry that holds your JSON Schema.

TypeScript, inside the argument to `query()`:

```typescript
options: {
  outputFormat: { type: "json_schema", schema: schema }
}
```

Python, as an argument to `query()`:

```python
options=ClaudeAgentOptions(
    output_format={"type": "json_schema", "schema": schema}
)
```

Once the agent finishes, the validated data is in the result message's `structured_output` field. If validation doesn't succeed within the retry limit, the result is an error.